`GET /v1/compliance/activities`, the Claude API endpoint that lists compliance activities for the authenticated tenant, tracks the lifecycle of agent deployments on the API platform with seven activity types. They are `platform_agent_deployment_created`, `platform_agent_deployment_updated`, `platform_agent_deployment_archived`, `platform_agent_deployment_deleted`, `platform_agent_deployment_paused`, `platform_agent_deployment_unpaused` and `platform_agent_deployment_run_triggered`. The tenant is the caller's parent organization, or the organization itself when it has no parent. Each of the seven values appears in an activity's `type` field and states what happened to the deployment.